For `minItems` in the Claude PHP SDK's `#[Constrained]` attribute, API enforcement covers two values only: 0 and 1. The argument is sent in the JSON schema for structured outputs, the feature that makes Claude's response follow that schema. Paired with `itemClass`, which names the nested model used for the array's elements, a value of 1 requires at least one `Address` object:

```php
class Address implements StructuredOutputModel { use StructuredOutputModelTrait; public string $street; }

class Profile implements StructuredOutputModel
{
    use StructuredOutputModelTrait;

    #[Constrained(itemClass: Address::class, minItems: 1)]
    public array $addresses;
}
```